**Q: I'm new to Claude Managed Agents and about to try async tools. When do I really need to think hard about safety?**

Consider safe use before you build anything, and give it the most attention in two situations. The first is a tool that takes a risky step, with a deploy and a payment being typical examples. The second is a design that relies on approvals. Async tools, in beta, let the agent continue working while tool calls run, and those calls are made by short scripts that the agent writes and Anthropic's servers run. Keep in mind that a stop, which halts the agent, usually leaves those scripts open. Anthropic's guide "Use async tools safely" addresses these cases.